While reviewing a long coding session in the company's log viewer, Dmitri notices that Claude's answer stops mid-sentence, although the equally long question above it is intact. He suspects a fault in the log pipeline.

The cut is the default behavior of Claude Desktop on third-party (3P). In the Claude and Code tabs, its OpenTelemetry export cuts captured model responses, tool content, and request and response bodies at 61,440 characters each. User prompts are not cut, which explains the complete question.

For request and response bodies, which the `rawApiBodies` category of `otlpContentCapture` captures, Dmitri can confirm a cut from the data. The body event carries `body_truncated` set to `"true"`, and `body_length` holds the full length in characters. If he needs longer values, the `otlpAttrMaxChars` key changes the limit, after a check that the collector and backend can accept the larger size.